Admin settings for Claude in Chrome, the Google Chrome extension that lets Claude act on websites, may affect your experience on a Team or Enterprise plan. Extension availability means your admin controls whether the extension is enabled for your organization. Site access means your admin can restrict which websites Claude is allowed to access, using allowlists and blocklists. If you're unable to install or use the extension, contact your organization's admin.